**`id` and `plugin_id` in a PluginVersion**

`id` and `plugin_id` are two different identifiers in the PluginVersion object that the Claude API's Create Plugin Version endpoint returns after an upload. `id` is the version's own ID, and `plugin_id` is the ID of the Plugin that the version belongs to. A sample response shows the prefixes `pluginver_` and `plugin_`:

```json
{
  "id": "pluginver_01KaZmQpRsTuVwXyZ2b4c6d8",
  "plugin_id": "plugin_01JyHfbRkZvD1gW7oTqXc3Ne"
}
```

The endpoint is in the Plugins API, available to Claude Enterprise organizations only, not to Claude Platform (Claude Console) organizations or organizations with HIPAA readiness enabled.